**Shortcuts for the `/doctor` screen before Claude Code v2.1.205**

In versions of Claude Code earlier than v2.1.205, the `/doctor` diagnostics screen had its own entries in the keyboard shortcut system. There was an action for the screen, called `doctor:fix`, and a context to place in a keybinding block, called `Doctor`. Both names date from the releases that preceded v2.1.205.